**Text already in memory, want answers with references**

*Beginner question. I have a couple of sentences in a string, not a PDF. If I paste them into my prompt there's nothing to cite. How should a C# app send them to Claude instead?*

Wrap the text in a document block. In the Claude API C# SDK that is a `DocumentBlockParam` whose `Source` is a `PlainTextSource`, which takes the string as a constructor argument. Give it a `Title`, enable citations on it, and place it in the user message's `List<ContentBlockParam>` next to a `TextBlockParam` holding the question:

```csharp
new UserMessageParam
{
    Content = new List<ContentBlockParam>
    {
        new DocumentBlockParam
        {
            Source = new PlainTextSource("The grass is green. The sky is blue."),
            Title = "My Document",
            Citations = new CitationsConfigParam { Enabled = true },
        },
        new TextBlockParam { Text = "What color is the sky?" },
    },
},
```

Citations into a plain text document arrive as `CitationCharLocation` values.